Configuration is handled three different ways across the attack-surface-analysis pipeline of the Claude Security plugin for Claude Code. What the default configuration reaches, and the gating of what default functionality leaves unused, belongs to stage 1. Combinations of non-default options that silently disable enforcement or leave accepted-but-inconsistent state belong to stage 3. Between those two sits the job of identifying early-reachable paths regardless of configuration, which falls to stage 2, the Early Reachability Audit.